# Troubleshooting `resources/read` in an MCP client

In the Model Context Protocol (MCP), version 2026-07-28, a client retrieves the contents of a resource by sending `resources/read` with the resource's `uri` in `params`. The operation supports caching. A typical request, shortened by omitting the required `_meta` fields, looks like this:

```json
{
  "jsonrpc": "2.0",
  "id": 2,
  "method": "resources/read",
  "params": {
    "uri": "file:///project/src/main.rs"
  }
}
```

**Symptom: the client shows one file after reading a directory.**
Check whether the code takes only the first item of the `contents` array in the result. A server MAY return multiple resource contents for a single read, and a directory resource that yields several files is the standard example. Process every item in the array.

**Symptom: the response holds no contents and asks for something more.**
The server has probably answered with an `InputRequiredResult`. Servers MAY send it to indicate that additional input is needed before the resource can be read, and it follows the multi round-trip requests mechanism. The client should gather the input and retry the request.

**Symptom: the retry is built incorrectly.**
A retried read includes `inputResponses` in the request parameters. If the server provided a `requestState`, that goes into the parameters too. The `requestState` value is included only when the server supplied one.

**Question: is a read request needed for a web address?**
When the scheme of the `uri` is `https://`, the client has an alternative and may fetch the resource directly from the web. This is an option and not a requirement. It is stated for the `https://` scheme, so it does not cover the `file:///` URI in the request above.